An organization may send user profile IDs from Amazon Bedrock or from Claude Models on Google Cloud (Google managed). It may expand its Claude usage into an additional account, project, or subscription that requires the programs it already has. Or it may reach Claude through Microsoft Azure, Google Cloud, or AWS and want an Anthropic program to take effect on that cloud. Each of these needs points to one Claude Platform feature: linked cloud accounts, which prove that the organization administers the account.